**`effortLevel` policy in Claude Desktop**

`effortLevel` is a string policy key, default null, that sets the default effort level for Claude Code sessions in Claude Desktop. The accepted levels are low, medium, high, xhigh and max. The managed value applies fresh at the start of every session, even if someone picked a different level from the picker in an earlier session. Team and Enterprise administrators can use it with Claude Desktop version 1.25927.0 or later. It doesn't apply to Cowork sessions in Claude Desktop.